The high-resolution image tier of the Claude API covers Claude Opus 4.7 and later models, which includes every model that supports the `computer_toolset_20260801` computer use toolset. An image for this tier may measure up to 2,576 pixels on its long edge and use up to 4,784 visual tokens in total. The visual token count is `⌈width / 28⌉ × ⌈height / 28⌉`, and the cap corresponds to approximately 3.75 megapixels. Screenshots for these models should be sized against the visual-token limit instead of a pixel total.